# Newcomer questions about MCP Member status

These answers follow SEP-2148, the MCP Contributor Ladder for the Model Context Protocol (MCP) project, a Final process proposal created on 2026-01-15. A Member is an established contributor who has shown ongoing commitment to MCP.

**Where should someone new begin?**
The suggested starting points are the Contributing Guide (modelcontextprotocol.io/community/contributing), the Discord and GitHub Discussions channels, working group meetings, and issues labeled `good-first-issue` or `help-wanted`.

**What changes on GitHub after becoming a Member?**
Membership in the GitHub organization comes with triage rights. Issues and pull requests (PRs) can be assigned to a Member, who may also create PRs in restricted repositories and use shortcut approval or review commands such as `/lgtm`. The community membership roster lists every Member.

**Can a Member lead a group?**
Yes. Members are eligible for the Working Group Lead and Interest Group Facilitator roles.

**What does the project expect in return?**
It expects continued good-faith contribution, responsiveness on assigned issues and PRs, adherence to the community guidelines and code of conduct, and help onboarding new contributors when possible.

**What happens after a long break?**
Three months without contributions may lead to emeritus status, which the ladder uses for inactive role holders. A Member returns through a simplified re-familiarization process.

**Is the rule the same one rung higher?**
No. For Maintainers, who hold merge rights in their areas, the threshold is 6 months without contributions and Core Maintainers review the case first. The move to emeritus revokes merge rights, and coming back means repeating security and governance onboarding.